**Q: If I allow my Console organization on the Capabilities page, my Managed Agents deployment script should work inside a Claude Code cloud session, right?**

Don't count on it. A program that creates or changes Managed Agents resources should run outside the Claude Code cloud session. Many of those requests, such as ones that send session events or run a deployment, fail whichever organizations you allow on the **Capabilities** page. Naming your Console organization doesn't fix them, and neither does allowing every organization.

These failures are part of the block on other organizations' credentials that starts the week of December 14, 2026 in Anthropic-hosted sessions with **None** or **Limited** network access. Run the script on your machine, in CI, or on your servers.